**Completed attestations on automatic controls**

A Completed (`completed`) attestation on an automatic control never appears in the Claude Compliance API security posture response; `attestation` stays `null`. While it is in effect, the result depends on the automatic check. With a failing check, `status` is `failed`, even where the check alone would give `review`, and `rating` is `failed`. The Security posture page shows that same control as Passed. With a passing check, the response reports the check's own status and the rating `passed`.